**Update Federation Issuer (Claude API)**

Update Federation Issuer is the Claude API endpoint `POST /v1/organizations/federation_issuers/{federation_issuer_id}`. It performs a partial update of a federation issuer, which is an external OIDC identity provider that an organization has registered and trusts for the RFC 7523 jwt-bearer grant. The path parameter `federation_issuer_id` is a string holding the ID of the issuer to change. Every body parameter is optional, so even the empty JSON body `{}` fits the request shape. The call needs an OAuth access token with the `org:admin` scope and does not work on archived issuers.